From Claude Haiku 5.5 and Claude Sonnet 4.6, 5, 5.5 and 5.6, through Claude Opus 4.6, 4.7, 4.8, 5, 5.5 and 5.6, to Claude Fable 5, 5.1 and 5.2 and Claude Mythos 5, 5.1 and 5.2, a wide range of models can supply a plan or course correction while another model works. Counted together they are 17. In the beta advisor tool, each of them is a valid advisor, the model consulted for guidance, when the executor carrying out the task is Claude Haiku 4.5.